The `endpoint_url` of a Claude API telemetry destination (an OpenTelemetry collector registered for an organization) can end in a path prefix such as `/otlp`. Leave out the per-signal path `/v1/traces`, since the API adds that part itself when it delivers. With the value below, traces go to `https://gateway.example.com/otlp/v1/traces`. For a collector that accepts traces on some other path, set `traces.endpoint_url` in addition.

```json
{ "endpoint_url": "https://gateway.example.com/otlp" }
```